**Q: Our collector gets events from Cowork sessions on laptops, but nothing from cloud sessions or chats. Is that a content capture setting?**

Check the collector first. Cowork sessions that run in the cloud, and chats in the unified Claude experience, send OpenTelemetry events only to a collector that meets the collector requirements for cloud sessions.

The collector must be reachable from the public internet. Among other requirements, the **OTLP endpoint** URL in **Organization settings > Data and privacy** must start with `https://`, contain no username or password, and use a hostname, not an IP address, that resolves in public DNS only to public IP addresses. Serve it on port 443 and require authentication. A noncompliant URL can still be saved and can still receive events from sessions on users' devices. Monitoring needs a Team or Enterprise plan.